**Did the user answer, or did the dialog time out?**

A clarifying-question dialog in Claude Code can close by itself after a period of user inactivity. Python Agent SDK code can distinguish that outcome from a real answer by checking for one key in the `AskUserQuestion` result. Its presence means the dialog auto-resolved, and its number says after how many milliseconds. No key means the user answered. The key is `afkTimeoutMs`.

```python
def auto_resolved(result: dict) -> bool:
    return result.get("afkTimeoutMs") is not None
```